**Q: Every team I've worked on has a pile of projects that never reach the top of the list. Did Claude Code do anything about that at CRED?**

CRED says it did. In Anthropic's customer story about the Indian fintech company, the team stated that Claude Code, Anthropic's command line tool for delegating coding tasks, "has empowered team members to independently drive projects end-to-end." The team tied this directly to its backlog: "As a result, initiatives that were previously lower on the priority list are now being taken up and completed faster, helping us accelerate delivery on work that might have remained on hold." The story presents this independence as perhaps the most significant of CRED's outcomes.